**`claude_skill_auto_enabled` (Claude Compliance API)**

The `claude_skill_auto_enabled` activity, or `ClaudeSkillAutoEnabled` object, records that a skill was turned on for a member automatically, not by the member. It is returned by the Claude Compliance API endpoint `GET /v1/compliance/activities`, and `user_id` names the member. The required `trigger` field gives the cause. Its value is "share" when another member shared an eligible skill with the member, directly or through a group, and the only other value is "unspecified".